A Claude Code plugin that was switched off earlier can be switched on again from the shell, without opening the in-session `/plugin` panel. The subcommand for this job is `enable`, with the form `claude plugin enable <plugin> [options]`. Typing `claude plugin enable formatter` finds where `formatter` is declared, re-enables it there, and reports that scope. When stdout or stderr isn't a terminal, the report reads `Successfully enabled plugin: formatter (scope: project)`. Someone running it in a terminal sees that line without its first word, `Successfully`.